**Q: Our tooling pushes Claude Code settings as individual keys and can't manage an `env` block. Is there another way to set the corporate launcher?**

Yes, use the `processWrapper` setting. It is a named, top-level settings key that carries the same value as the `CLAUDE_CODE_PROCESS_WRAPPER` variable, namely the absolute path of the launcher that Claude Code's own processes start through:

```json
{
  "processWrapper": "/opt/corp/launcher"
}
```

The key requires Claude Code v2.1.210 or later. Earlier versions ignore it as an unknown key, apply no launcher, and report no error. If both forms are set, `CLAUDE_CODE_PROCESS_WRAPPER` takes precedence. Claude Code never reads `processWrapper` from a project's `.claude/settings.json` or `.claude/settings.local.json`.